**What Claude Code sent and requested after version 2.1.273**

Claude Code exchanges information with several parties besides the model, including LLM gateways, telemetry systems, feedback reports and the Claude account used to sign in. Version 2.1.273, dated September 15, 2026, adjusted all four channels.

One change reduced what was sent. Reports filed with `/bug` or `/feedback` carried information about the last API request, and 2.1.273 limited it to model-behavior parameters: the model, the system prompt and the tools. Request metadata was left out, and so were fields supplied through the `CLAUDE_CODE_EXTRA_BODY` environment variable.

Two changes added detail, each behind an environment variable. For OpenTelemetry, `OTEL_LOG_TOOL_DETAILS=1` gained an additional effect: cost and token metrics also carried the real agent, skill, plugin and MCP server names. For LLM gateways, the release introduced a group of request headers that a user opted in to with `CLAUDE_CODE_GATEWAY_HINT_HEADERS=1`. The five header names were:

- `x-claude-code-request-class`
- `x-claude-code-agent-type`
- `x-claude-code-prev-tool-durations`
- `x-claude-code-compaction`
- `x-claude-code-context-compacted`

These two variables differed in history. The gateway headers were listed as an addition in 2.1.273, while `OTEL_LOG_TOOL_DETAILS=1` was listed as a change to an existing setting. Anyone who already had the telemetry variable set to `1` therefore gained the real names on those metrics with the upgrade, and gateway operators had to opt in before the headers were sent.

The fourth change concerned access. Signing in to Claude Code with a Claude account began to request access to the user's claude.ai plugins as well, in addition to what the sign-in already asked for.